**Onboarding lab: find the Workspace geo field in the Claude Console**

Goal: see where workspace geo is set, and learn which platforms give you nothing to set. Workspace geo determines where data is stored at rest and where endpoint processing, such as image transcoding and code execution, takes place. It is independent of inference geo, which governs where the model runs for a request.

*Exercise, for the first-party Claude API*

1. Open `platform.claude.com/settings/workspaces` in the Claude Console.
2. Click **Create workspace**. The Console opens the Create workspace page at `platform.claude.com/settings/workspaces/new`.
3. Type a name for the workspace.
4. Look at the **Workspace geo** field and confirm its value. At present `"us"` is the only one offered.
5. Click **Create workspace** to finish.

*What to notice.* Step 4 is your single opportunity. Workspace geo is fixed when the workspace is created, and it cannot be changed afterward.

*If your screen differs.* Learners on Claude Models on Google Cloud (Anthropic managed) will not find the field, because the Console doesn't display it for that platform. Nothing is broken: workspace geo is not configurable there, and all of its workspaces use `"us"`.

Claude Platform on AWS also lacks a configurable workspace geo. Claude Managed Agents sessions started on that platform run with an effective workspace geo of `"us"`, which matches the one value currently available.

*Check your understanding.* A colleague asks you to move last month's workspace to a different workspace geo. Two separate reasons make that impossible today: the value is permanent once the workspace exists, and no value other than `"us"` is currently available.